A team worried that auditing its Claude API bill will add to the bill can pull the figures without spending tokens, because fetching a report is not a model call. What can block the team is access: an individual account has no credential for these reports, and for organizations the required credential differs by organization type and platform. The reports of real usage and cost come from the Usage and Cost Analytics API.